The lead-finder skill in Anthropic's Small Business plugin normally targets 40 to 60 companies, but it makes room for a customer profile that is genuinely narrow. If only 12 companies exist, for example, Claude is to deliver those 12 and say so, and the skill calls a short honest list fine. It warns that padding with poor fits to hit a number "destroys the ranking, which is the entire value of the deliverable."